`validate-hook-schema.sh` is a utility script in the hook-development skill of Anthropic's plugin-dev toolkit. It validates the structure and syntax of hooks.json, the file in which a Claude Code plugin configures its hooks. The skill's implementation workflow runs it with the path of the configuration file as its argument:

```bash
scripts/validate-hook-schema.sh hooks/hooks.json
```